Under the `modernize-transform` command of Anthropic's Code Modernization plugin, legacy code that cannot build locally takes dual execution (running old and new code on the same inputs) off the table. The tests then assert against recorded traces and golden-master fixtures: real production outputs, captured reports and SME-confirmed examples. Claude is told to disclose this in the plan and in `TRANSFORMATION_NOTES.md`, with the wording "equivalence is trace-based; legacy was not executable here", so that reviewers know how strong the proof is.